If test files turn out to have been deleted or edited, a person reviews them, and Claude is instructed not to restore or revert them on its own. This fits a wider limit on Claude during verification: it may not hand-edit the built code, the tests, an output or a result to improve a verdict. The instruction about removed or changed tests appears in the closing guidance of `/code-modernization:modernize-verify`, part of the Code Modernization plugin for Claude Code.